**What an `fdrl_` identifier refers to**

An identifier that starts with `fdrl_`, namely `fdrl_01SDCCSbTxrXDpWc1phhtcfK`, names the federation rule in the Claude API's example response for Update Federation Rule (`POST /v1/organizations/federation_rules/{federation_rule_id}`). A federation rule is an authorization rule binding an external OIDC identity to Anthropic. The value sits in the top-level `id` field of the `FederationRule` object. That example also contains an ID starting with `svac_`, which belongs to the target service account and not to the rule.